How does a Rust service recover from a refused Claude API request? The beta Rust SDK includes no middleware for it, which leaves two paths. If the platform supports server-side fallbacks, a beta feature, the request asks the server to do the work. If it does not, the developer's own code resends the request to the fallback model. The server-side path chains `add_beta()` and `fallbacks()` on the `MessageCreateParams` from `anthropic::types::beta::messages` and sends through the beta client:

```rust
let params = params
    .add_beta("server-side-fallback-2026-07-01")
    .fallbacks(BetaFallbacksParam::Default);
let message = client.beta().messages().create(params).await?;
```